At an architecture firm on Claude Enterprise, Tomás wants to undo the company-wide install rule on a drawing-review add-on. His worry is the structural engineering team, which has its own carefully chosen rule for the same add-on, and he has been copying it into a notes file in case the reset wipes it.

The reset leaves that rule untouched. In the Claude Plugins API, calling Remove Plugin Installation Setting with the `organization` target returns the organization-owned Plugin to its marketplace's default installation setting and leaves the settings of RBAC Groups in place:

```
DELETE /v1/organizations/plugins/{plugin_id}/installation_settings/organization
```

After the call, the engineering group still holds its own setting for that Plugin. If the Plugin already inherits its marketplace's default, it holds no `organization` setting, and the request returns 404. The call needs an Admin API key with the `write:plugins` scope.